**Questions about credentials for GitHub work in Claude Managed Agents (Python SDK)**

*How many GitHub credentials does a full setup involve?*
Two, with different jobs. A GitHub Personal Access Token is set as `authorization_token` on the session's `github_repository` resource, and it covers git access to the repository. An OAuth credential for the GitHub MCP server is stored in a vault, and the vault's ID goes into `vault_ids`.

*Can the clone token serve as the MCP login?*
No. The clone token is not MCP authentication. It authenticates the branch push through Anthropic's git proxy, while the MCP `create_pull_request` tool authenticates through the vault.

*Does either secret belong on the agent?*
Neither does. `client.beta.agents.create` only says which MCP server exists and exposes its tools:

```python
agent = client.beta.agents.create(
    name="GitHub Agent",
    model="claude-opus-5-6",
    mcp_servers=[{
        "type": "url",
        "name": "github",
        "url": "https://api.githubcopilot.com/mcp/",
    }],
    tools=[{"type": "mcp_toolset", "mcp_server_name": "github"}],
)
```

The `mcp_toolset` entry points at the server by name, so `mcp_server_name` must be the same string as the server's `name`. An agent that edits and pushes code through `bash` also lists the built-in `agent_toolset_20260401` in `tools`.

*Where do the credentials enter, then?*
Both arrive in the second step, `client.beta.sessions.create`. That call takes `agent=agent.id`, `environment_id=env_id`, `vault_ids=[vault_id]` and a `resources` list holding the repository and its token.

*Can code in the container read the clone token?*
It cannot. The token is never placed inside the container; the proxy injects it after a request leaves the sandbox. API responses never echo it either.

*Which permission does the token need?*
For a fine-grained PAT, `Contents: Read` allows cloning only, and `Contents: Read and write` allows pushing changes and creating pull requests.